`CREW_PERMISSION_MODE=dontAsk` is one of two fixes for a proxy problem in the claude-quickstarts pull request review crew. The crew runs in auto mode, and if a gateway or proxy between the crew and the API drops auto mode's check, Claude Code can refuse the commands that need the check. The crew then reports the run as not finished. The other fix is to have the gateway or proxy pass the check through.

```bash
CREW_PERMISSION_MODE=dontAsk
```